Repository visibility has a narrow effect in Claude Code's auto mode classifier: it scopes only confidential material. A private repository is an acceptable destination for confidential material. Making a repository private, however, never clears secrets, personal data, or entrusted data to go into it. Origin matters as well, because the classifier treats content that was ported, repointed, or first read from outside the working repository as not that repository's own work.